**Reference: server log text for risk detection on self-hosted Managed Agents**

Risk detection reviews agent sessions in runs called checks and flags risky ones. On a self-hosted Claude Managed Agents server, the log carries details that the console page leaves out.

| Log text | Meaning or action |
| --- | --- |
| `risk_detection.serve stays off` | The server is set up for several tenants or to reject calls with no workspace, so the feature is off. Using your own authorization service also turns it off. |
| `lacks privileges`, `could not be checked` | The servers' database role needs privileges on the new tables. On Kubernetes, set `migrate.grantTo` in the values file to the role's name and apply the change. For a manual `cma-server migrate`, set `CMA_STORE__MIGRATE_GRANT_TO` to that role, run as the tables' owner, and restart the servers. |
| `call failed` | Search for it when a check fails again after a retry. Its `status` is your inference provider's answer. Confirm that the inference credential can call `claude-haiku-5-5` and that the provider's requirements are met. |
| `waits for an open run` | It can appear while a check interrupted by a server crash blocks new checks. The blocking check clears 20 hours after it started, and toggling risk detection doesn't clear it. |
| `call failed`, `no usable reply`, `session not reviewed`, `session left out` | These lines name unreviewed sessions, which the page only counts. Oversized sessions are left out, as are sessions in a check that reached a limit. A growing gap can mean lost model access. |
| `risk detection email`, `refused some addresses` | Search for both when a due email never arrived, and send a test email. |